**Can a sandboxed agent launch its own helper sessions?**

A common fan-out idea in Claude Managed Agents (beta, header `managed-agents-2026-04-01`) has an agent call the Claude API from its `limited` cloud sandbox to start helpers. Take the plan step by step, assuming a key from the session's organization.

1. *Create a helper agent and a session for it.* Creating or updating agents, sessions, environments or deployments returns 400.
2. *Give the helper its input.* Adding a file to a session returns 400, and so does rotating a repository's token.
3. *Tell the helper to begin.* Sending session events returns 400. Running or unpausing a deployment instead meets the same error.
4. *Check progress.* Reading agents, sessions, environments, deployments and session resources is unaffected.
5. *Clean up.* Archiving any of the four resource types is unaffected, as is deleting sessions, environments or session resources.

The first three steps are the ones that start work, so the plan cannot run from the sandbox. A key from another organization does worse: steps 1 to 3 return 400 or 403, and other requests for agents, sessions, environments or deployments, reads included, return 403.

A prototype of this plan may pass every step today. These errors reach sandboxes in stages from December 14, 2026, and a success before your sandbox's turn says nothing about the days after it. Move the create, update, file, token and event calls out of the sandbox while they still work.